**Surely environment variables beat a named profile in `ant`? My wrapper script sets `ANTHROPIC_BASE_URL` to our proxy and then calls `ant --profile`.**

They don't in this case. When an `ant` command uses `--profile` (the flag that selects a named profile), its requests to the Claude API ignore `ANTHROPIC_BASE_URL`. They also ignore any `Authorization` or `X-Api-Key` line in `ANTHROPIC_CUSTOM_HEADERS`, the variable that adds your own HTTP headers. The exception is when you pipe a key or token to the command.

To send profile-based traffic through the proxy or gateway, name it in one of two places: the profile's `base_url` setting, or the `--base-url` flag on the command.

```bash
ant --profile staging --base-url https://proxy.example.com models list
```